`user_location.timezone` on the Claude Managed Agents `web_search` tool must be a valid IANA zone, and an invalid one is among three provider-dependent rejections. The second is a `user_location.country` that is unsupported, with a message ending `not a country the search provider supports`. The third is a listed domain that Anthropic's crawler may not access. These checks happen along with format validation, at agent create or update and at a session create or update that supplies `tools`.

```json
{
  "type": "web_search",
  "name": "web_search",
  "enabled": true,
  "user_location": { "type": "approximate", "country": "US", "timezone": "America/Los_Angeles" }
}
```